**Questions and answers: tracking AI citations with Atlan's AEO Skills plugin**

**Who makes the plugin, and where is it listed?**
Atlan makes "AEO Skills: AI Visibility Audit and Reports". It appears in the Claude marketplace in the Marketing, APIs and Websites categories.

**What does its Verified label mean?**
Verified is a developer tier. Plugins with that tier come from developers whose identity Anthropic has verified.

**What kind of work is the plugin for?**
Its listing names answer engine optimization (AEO), generative engine optimization (GEO) and AI SEO.

**How does it show whether AI services mention a site?**
The `ai-citation-tracker` skill does this. As the listing describes it, the skill follows ChatGPT, Claude, Perplexity, Gemini and AI Overviews to see whether they cite the user's site or name the user's brand. It also identifies who those services cite instead.

**Is there a regular summary of citations?**
Yes, the `weekly-ai-visibility-report` skill produces one. The weekly report covers AI citations and brand mentions, the competitors that were cited instead, and whether past fixes worked. A user would call on it for a weekly AEO report, for AI share of voice, or to share a report.

**Will the plugin rewrite a page that is not being cited?**
No. The listing says that the plugin reports and advises, and that writing or publishing content is outside what it does.